**Q: I added a top-level `oneOf` to my upload tool's input schema, and now calls from Claude don't seem to arrive. Related?**

It could be. For an MCP tool that receives files from Claude through the experimental `io.modelcontextprotocol/files` extension, four keywords must stay off the root of `inputSchema`: `x-mcp-file`, `allOf`, `anyOf`, and `oneOf`. If the root has any of them, calls of the tool might not reach your server.

Those four aren't the only risk. Other root keywords, such as `patternProperties`, can stop file transfers.

Remove the root `oneOf` and check each call's arguments in your own code. The `x-mcp-file` marker, which identifies an argument that takes a user's file, goes on the object schema of a top-level argument such as `file`, and never on the root.